**LiteLLM as a gateway for Claude for M365**

LiteLLM is a third-party proxy service that can serve as the LLM gateway for Claude's Office add-ins. Requests from the add-ins pass through it to Anthropic, Amazon Bedrock, Google Cloud Vertex AI, or Azure. Anthropic doesn't endorse, maintain, or audit LiteLLM's security or functionality. The example LiteLLM configurations that Anthropic provides for the add-ins are informational only, may become outdated, and are used at the organization's own discretion.